For every seasonal beer, a craft brewery's internal tool needs a batch sheet and then label copy, each judged by its own checklist. The developer planned to submit both jobs to the agent together.

In Claude Managed Agents (beta), each job is an outcome: a description plus a rubric that a grader scores. A session supports only one outcome at a time, so the two run in sequence. The tool sends the batch-sheet outcome, waits for its terminal `span.outcome_evaluation_end` event, and only then sends the second. The session retains the history of the batch-sheet outcome. In Python, where `LABEL_RUBRIC` is a markdown string:

```python
client.beta.sessions.events.send(
    session_id=session.id,
    events=[
        {
            "type": "user.define_outcome",
            "description": "Write label copy for the autumn ale",
            "rubric": {"type": "text", "content": LABEL_RUBRIC},
        }
    ],
)
```